**Clio: studying product usage in aggregate**

Anthropic wants to understand two things about the AI systems it builds: what impact they have in the real world, and how people use its products. It pursues both through aggregated, privacy-preserving analysis of data, an approach meant to produce insight while keeping user privacy and the confidentiality of sensitive information intact. Clio is one example of that approach. It is a system that lets Anthropic see important trends and behaviors without compromising the privacy of individuals or the confidentiality of customers.

The word "aggregated" describes the level at which Clio works when it is run for research or to analyze product usage as a whole. In those runs the system anonymizes information and combines it automatically. What comes out is a set of general patterns and trends, with private or sensitive details left out. Every insight concerns a broad pattern, and Clio in this role never analyzes how a specific person or a specific customer behaves. A question about trends across Anthropic's products fits this use of Clio, while a question about what one named customer did falls outside it.

These properties are tied to the purpose of the run, which is research or aggregate usage analysis. Anthropic also operates a different version of Clio to improve its safety systems, and results from that version can be linked back to individual accounts under strict access controls.

Readers who want technical depth can turn to Anthropic's research paper on Clio. It covers the system's architecture and the privacy evaluations in detail, and it describes the version used for safety work as well.